Bulk Edit Listings for Etsy is a plugin in the Claude marketplace, made for people who sell on Etsy. It edits many Etsy listings at once: it changes prices, adds tags, sets the category, colour or occasion, and switches the shipping profile. The plugin shows every listing as it looks before and after a change. It can also schedule a change for later and undo edits that have already been made.